"The AI investment firm", a guide from Anthropic, describes two kinds of requests that legal counsel at investment firms make of Claude. The first is review work: counsel ask Claude to go through trading and deal agreements and side letters. The second is drafting: when the business has questions about fund documents, Claude writes draft answers, and counsel review those drafts.